Forty turns into a tabletop campaign, a game-master companion built on the Claude API has most of its long history in the prompt cache of `claude-fable-5-1`. That model declines a turn, the app resends the conversation to a second model, and the developer wonders why the cached history didn't simply carry over.

Prompt caches belong to one model. What Claude Fable 5.1 had cached is not in the fallback model's cache, so the retry writes the conversation there.

Fallback credit addresses this cost. It bills the part of the conversation that was already cached at the cache read price instead. If the developer writes the retry himself, he redeems the credit by sending the token from the refusal. Server-side and client-side fallback apply it for him. The retry remains a separate charge at the fallback model's prices, added to any charge for the refusal.